# Translating a Python SDK deployment call into raw HTTP

A prototype written with the Python SDK sometimes has to be reproduced in a setting that only sends plain HTTP requests. For a Claude Managed Agents scheduled deployment, which starts an agent session each time a cron schedule fires, the Python version looks like this:

```python
deployment = client.beta.deployments.create(
    name="Weekly compliance scan",
    agent=agent.id,
    environment_id=environment.id,
    async_tools={"type": "enabled"},
    initial_events=[
        {
            "type": "user.message",
            "content": [{"type": "text", "text": "Run the weekly compliance scan."}],
        },
    ],
    schedule={
        "type": "cron",
        "expression": "0 20 * * 5",
        "timezone": "America/New_York",
    },
)
```

The translation has three parts.

**Endpoint.** The method corresponds to `POST https://api.anthropic.com/v1/deployments`.

**Body.** Each keyword argument becomes a JSON key with the same name: `name`, `agent`, `environment_id`, `async_tools`, `initial_events` and `schedule`. The `agent` and `environment_id` keys can't be dropped, since both are required, and they use the shapes known from `sessions.create`.

**Headers.** The HTTP request carries four of them:

```
x-api-key: $ANTHROPIC_API_KEY
anthropic-version: 2026-10-21
anthropic-beta: managed-agents-2026-04-01
content-type: application/json
```

The third header is the easiest one to overlook, because nothing in the Python code mentions it. Scheduled deployments are a beta feature that requires `managed-agents-2026-04-01`, and the SDK attaches that value automatically to `client.beta.deployments.*` calls and to `client.beta.deployment_runs.*` calls. A hand-built request gets no such help and has to state the header itself.